A freelance translator uses Claude most days, and a friend tells her that companies hand over account information to anyone who sounds official on the phone. She wants to know what rule Anthropic follows before releasing records tied to an account like hers.

Anthropic PBC, the company behind Claude, discloses account records solely in accordance with two things: its Terms of Service and applicable law. Those are the only grounds for a disclosure. Law enforcement agents have a route for asking, which is an emailed request from an agent authorized to gather evidence in connection with an official investigation. The same standard governs the records sought that way. For the translator, the Terms of Service are the Anthropic document to read, and applicable law is the other half of the rule.